**The Python EFS samples build a client with no arguments. How is it getting admin rights?**

*Doing Google Cloud storage setup for our platform, and `anthropic.Anthropic()` looks too bare to me.*

The sign-in happens in your shell beforehand. For Enterprise Frontier Safeguards (EFS, beta) storage setup, clear any API key, log in as an admin with the `ant` CLI, and export the access token:

```bash
unset ANTHROPIC_API_KEY
ant auth login --profile admin --admin
export ANTHROPIC_AUTH_TOKEN=$(ant auth print-credentials \
  --profile admin --access-token)
```

After that, the Python SDK calls that register keys and save buckets start from the plain client:

```python
client = anthropic.Anthropic()
```

Because the token is short-lived, a 401 means it's time to rerun the `export` line. A Console Admin API key can't save buckets or keys.